At a regional gym chain, a media buyer needs his manager's sign-off before adjusting a campaign, and someone has to watch the results afterward. He asks whether a tool in Claude can help with that step, and whether it would make the change on its own.

The relevant skill is ads-change-approval, part of the Ads Reporting & Optimization plugin that Automations.app offers in the Claude marketplace. Its description says to use it when action approval and monitoring is the primary task, which matches his situation. The description opens with a limit: "Draft only."

That limit answers his second question. What the skill produces is a draft, which he can bring to his manager. It agrees with how Automations.app describes the whole plugin, as a set of 18 read-only skills.